A new hire on an accounting team reads two rule reviews, one terse and one in bullets, and asks why they look so different.

Each comes from a different mode of the tres-rollup-review skill in the TRES Finance plugin for Claude Code. Mode A is the pre-create gate invoked by the tres-rollup-rules skill, and it returns one line per candidate rollup rule, plus any overlap notes:

`<#> <name>: PASS (<subtx>/<tx> sub-txs)`, `DROP — <reason>` or `FIX — <change>`

Mode B is the standalone review of submitted or pending rules. It produces one findings block per rule as a flat bullet list, each bullet with concrete evidence. Checks that found nothing are omitted, and the impact line is always included. A clean rule reads: "Reviewed *<name>* (id <id>) — matches ~<count> sub-txs across ~<tx count> txs. No issues."